A leatherworker has a well-built shop entry for a brown card wallet, complete with photos, thread colour choices and a field for initials. Now she is releasing a slightly slimmer version and does not want to rebuild all of that by hand.

The `copy-a-listing` skill does this work. It belongs to the Create Listing for Etsy plugin in the Claude marketplace, and it makes a new Etsy listing from one the seller already has, for a similar product. The skill reuses the original listing's facts, photos, options and personalization, and it supplies new text. For the slim wallet, the thread choices and the initials field carry over while the wording is fresh. The skill is used when a seller wants to duplicate or clone a listing, and the starting point is the seller's own listing.